The Vaults page of the Claude Managed Agents docs shows a pattern for per-end-user agents, illustrated with a made-up example called "Alice's Slack digest". Vaults hold credentials, and the pattern gives each end user a vault of their own. The vault's metadata carries this key:

```
external_user_id
```

The launch-your-agent skill's example bank lists the pattern among the worked examples found inside the docs themselves.